`CLAUDE_CODE_PROCESS_WRAPPER` (Claude Code v2.1.208 or later, ignored on Windows) sends the processes that Claude Code starts from its own binary through a corporate launcher, but it doesn't apply to a session a user starts in a terminal. That session runs however it was invoked. To cover it, put a script named `claude` in a directory earlier on `PATH` that runs the launcher with the real binary, and don't replace the managed symlink. The background service and its sessions start without a `PATH` lookup, so the two launchers don't stack there.